**Design question: we want to alternate between Claude Opus 5.5 and Claude Fable 5.1 in one thread. One message history per model, or a shared one?**

Use one shared history. On models with preserved thinking, which covers both of those, a mid-conversation switch consists of changing the model ID and continuing to send the whole conversation. Don't maintain a separate transcript for each model, and don't remove thinking blocks before the switch. Filtering is the Claude API's job: a block that the new model can't use is dropped for that request, isn't billed, and never causes an error. Leave the system prompt, tools, and earlier messages unchanged as well, unless the new model doesn't accept system messages.